**Custom instructions for a Claude Tag AWS role**

Custom instructions are where you tell Claude in Claude Tag what a connected AWS role is for. After connecting the IAM role, add a line to the custom instructions of the scope in which the role's bundle applies. A line like this one names the tool, the resource and the region, and says that access exists:

```text
Use the AWS CLI to read the S3 bucket example-reports in us-west-2. AWS access is already set up.
```